**I only have a few MCP tools most days, but sometimes a lot. Can Claude Code defer them only when they'd take up too much context?**

Yes, with threshold mode: set `ENABLE_TOOL_SEARCH=auto`. Claude Code compares the combined size of the tool definitions it would normally defer against the context window. Below 10%, they load upfront. Once they reach 10% or more, tool search switches on and Claude loads those tools on demand.

The switch can be sticky. After tool search is on, those tools may remain deferred even when the total drops back under 10%. For a different cutoff, use `auto:N` with `N` between 0 and 100; `auto:5` sets it at 5%.